For users to open the import wizard with "Import…" under Settings > Import & export, an admin has to switch the wizard on first. How that's done in Claude Desktop on 3P (Claude Desktop on a third-party provider) depends on how settings reach devices. With MDM or a bootstrap server, the admin gives `enabled` the value `true` under `claudeAiImport`. In the Enterprise Admin Console, the admin goes to Capabilities > Claude.ai data import and turns on Enable import. Member data export must also be on in claude.ai before Claude Enterprise history can come over.